**Review, narrow, summarize: a multi-step Claude Code run from the shell**

Suppose you want Claude Code to review a codebase for performance problems, then look closely at the database queries, then summarize everything it found, all from the command line without an interactive session. Start with `claude -p "Review this codebase for performance issues"`. Send the second step as `claude -p "Now focus on the database queries" --continue`, and finish with `claude -p "Generate a summary of all issues found" --continue`. What links the later calls to the first is the `--continue` flag, which adds each prompt to the most recent conversation.